Lena maintains a data-cleanup service for a museum's collection catalog. Her home-made script calls Claude, runs whatever action comes next and calls Claude again, and she is tired of debugging that cycle. Still, she likes running the program on the machine she already looks after.

The Claude Agent SDK suits her. Among the three paths for building with Claude, it sits in the middle on control versus offloading. It provides the agent loop, which is the cycle her script implements, along with tool execution, and both run in a process she operates. Lena can retire her hand-written loop and keep operating the process herself. With the Messages API, she would have the most control but would go on writing the loop and running her own tools and infrastructure. Claude Managed Agents would take her further the other way, with Anthropic hosting the loop, tool execution, and runtime.